An eval run with no reps, splits, judge explanations, attachments or confidence intervals can still get a hillclimb report on Claude Platform. Absent data is simply not shown, while the same items are drawn whenever they exist in the state. This show-what-is-present behavior belongs to the hillclimb renderer, the component that turns `state.json` into `report.html`. The smallest state that it handles needs just three fields: `metrics`, `variants` and `examples`.